Someone hand-writing a profile config for the Claude SDK can leave out one piece of bookkeeping and still have the file accepted: without it, the SDK assumes the file follows the current version. In files that the SDK writes itself, the value is added automatically. Config and credentials files both carry it at the top level as a `major.minor` string, `"1.0"` for example. The field's name is `version`.